**Should a user's follow-up be forwarded immediately, or queued? Claude's latest response called `read_file` and didn't call `wait`.**

Queue it if it can wait. With async tools on the Messages API, Anthropic recommends a short text that asks Claude to make any tool call that the user's message needs, or else to reply in a response with no call. That text is added to the answer to a `wait` call, the call Claude makes when it has nothing to do until a running tool reports. While Claude is calling other tools, such as your `read_file`, no wait answer exists to carry the text, and Claude's reply often doesn't reach your application. Keep the user's message until a response calls only `wait` or ends the turn, and send it then.